Two friends are naming a neighborhood bakery and have a list of ideas. They want to know which web addresses are still free, what each would cost, and how far toward buying one they can get without leaving a chat.

The MuuMuu Domain plugin from GMO Pepabo, listed in the Claude marketplace, covers the search and the start of the purchase. Connected to the Muumuu Domain registration service, it lets users look up available domains, compare pricing and begin the purchase procedure, all through conversation with an AI. Payment is the step that happens elsewhere. The buyer completes it personally on the Muumuu Domain site, so the friends would choose their name in the chat and then one of them would pay on that site.